**The `inputSchema` passed to `app.registerTool`**

`inputSchema`, in the definition passed to the MCP Apps SDK function `app.registerTool`, describes the input of an app tool, a tool that Claude calls to change an open MCP App. Its value must be a schema object from a library that implements Standard Schema with JSON Schema output. zod 4.2 or later is one such library. In TypeScript, a zod schema for a tool that takes an item name looks like this:

```ts
inputSchema: z.object({ name: z.string().describe("The item to add") })
```